**`claudeCode.scrollToBottomOnSend` and `claudeCode.pinPrompt`**

Both of these Claude Code VS Code extension settings affect scrolling, and both default to `true`. `claudeCode.scrollToBottomOnSend`, available from extension v2.1.275, scrolls the conversation to the bottom when you send a message. With it off, the conversation stays where you left it. `claudeCode.pinPrompt`, available from v2.1.330, keeps your message pinned at the top while you scroll through Claude's reply.